Someone who wants to track ocean shipments and containers from within Claude can look in the Claude marketplace on claude.com, where a plugin for that purpose is listed under the name Terminal49. The listing page at claude.com/marketplace/plugins/terminal49 is also the place to get it, since users add the plugin to Claude from there.